**Reads succeed, but deleting a file returns 403. What should I check?**

*We use the Claude Compliance API to delete projects and files, and I can't tell whether the key is at fault.*

Start with the usual causes of 403 Forbidden. The key may lack a scope that the request needs, or it may be the wrong type of key. In those cases, create a key that carries the missing scope or switch to the right key type, then resend.

Project and file deletes have one more possible cause: the organization's settings can refuse the delete, and that also arrives as a 403. Read the error message before you issue new keys. Whatever the cause, do not repeat the request unchanged, because 403 is not a retryable status.